Each Monday, a solar-panel installer wants one thing from its agent: a finished dataset of last week's job sites. The developer's draft opens every run with a chatty prompt and hopes the result is complete.

Because the job is a single deliverable, a different starting event fits. In a Claude Managed Agents scheduled deployment, which creates a session on each cron firing, `initial_events` holds the events that start a run. The default is the same as for sessions: a run that exists to produce one deliverable, such as a weekly report, a scan's findings file or a dataset, starts with `user.define_outcome` plus a drafted starter rubric. The dataset is an artifact that the grader can score.

`user.message` belongs to runs that are conversational or have no checkable output, and to runs whose work is changing records in outside systems. Deployments require the `managed-agents-2026-04-01` beta header.